A developer advocate hears that people abandon his notebook early, some because their Python is too old and others because the notebook assumes background that they lack. The cookbook-audit style guide in the anthropics/claude-cookbooks repository says a notebook's Prerequisites & Setup part should state the general requirements that a user needs in order to be successful, and that these come in two kinds. Software requirements include examples such as python >= 3.11 and anthropic>=0.71. Non-software requirements include a working knowledge of Python or familiarity with RAG architecture. The guide's template sorts prerequisites into three groups. Required Knowledge holds items like Python fundamentals. Required Tools holds items like Python 3.11 or higher and an Anthropic API key. Recommended holds items like familiarity with async/await patterns in Python. He fills in all three groups for his notebook.